**Q: One of my managers has 10 direct reports. Does the org-planning skill in Anthropic's HR plugin count that as a warning sign?**

It does not, although 10 is above the range that the skill calls healthy. The number of direct reports under a manager is called span of control. In its healthy org benchmarks, the org-planning skill of the human-resources plugin (anthropics/knowledge-work-plugins) sets the healthy span of control at 5-8 direct reports. Its warning sign is a span of fewer than 3 or more than 12 direct reports. A manager with 10 reports therefore sits between the top of the healthy range and the upper warning threshold, while one with 2 or with 13 would trip the warning.